Someone who asks Claude for a report, a plan or a brief gets the resulting draft next to the conversation, in a side panel. This holds for drafts that Claude writes in chat and for those it writes in Cowork. Anthropic's changelog files this behavior under the product Claude and the feature named Artifacts.